To tell a coordinating agent in Claude Managed Agents (beta) which other agents it may hand work to, you declare a roster of up to 20 entries. Delegation is not set up as a tool, so adding something to the `tools[]` array is the wrong approach. The roster entries go in `subagents.predefined_agents`, within a block of type `multiagent_20261001`, and that block is passed as the top-level `multiagent` field when calling `agents.create()` or `agents.update()`. This type needs the `managed-agents-2026-04-01` beta header, which the SDK sets automatically, and it isn't accepted on Amazon Bedrock.